Henrik runs a university computer lab where students use Claude Code in the Claude Desktop app. He wants the app's browser to show students' own projects and no outside websites at all.

Setting the `disableBrowserExternalNavigation` managed setting to `true` does this:

```json
{ "disableBrowserExternalNavigation": true }
```

It blocks all external navigation in the Code tab's Browser pane for both users and Claude, including sites on the organization's allowlist. In the Code tab, localhost dev servers and file previews keep working, so students can still view their apps. HTML previews in SSH and WSL sessions, however, don't run scripts, so charts and tables drawn by scripts stay empty.

Henrik should also know that in Desktop's Cowork and chat, this key turns the built-in browser off for users and Claude, including for localhost pages.